**`MessageNewParams` in Go and `MessageCreateParams` in Java**

`anthropic.MessageNewParams` (Go) and `MessageCreateParams` (Java) hold the request for Claude on Amazon Bedrock (`bedrock-runtime`). Go fills a struct and passes it, with a context, to `client.Messages.New`. Java chains a builder and passes the result to `client.messages().create`. The `us.` prefix makes both calls US regional. Because models numbered 4.6 or lower lack support for API version `2026-10-21` on Bedrock, pin an SDK version that predates that default.

```go
ctx := context.Background()
message, _ := client.Messages.New(ctx, anthropic.MessageNewParams{
	Model:     "us.anthropic.claude-opus-4-6-v1",
	MaxTokens: 256,
	Messages: []anthropic.MessageParam{
		anthropic.NewUserMessage(anthropic.NewTextBlock("Hello, world")),
	},
})
```

```java
var message = client.messages().create(
    MessageCreateParams.builder()
        .model("us.anthropic.claude-opus-4-6-v1")
        .maxTokens(256)
        .addUserMessage("Hello, world")
        .build()
);
```